**Describing tools to Claude**

For Claude to call a function, the request states what the function is called, what it does and which inputs it takes. Each input gets a type and a description, and mandatory ones are listed as required. Several functions are offered together in one list:

```python
tools = [
    {
        "name": "calculator",
        "description": "Adds two number",
        "input_schema": {
            "type": "object",
            "properties": {
                "num1": {"type": "number", "description": "first number to add"},
                "num2": {"type": "number", "description": "second number to add"},
            },
            "required": ["num1", "num2"],
        },
    },
    # further definitions go here
]
```

In the Claude Messages API, shown here in Python, each list item is a tool definition made of `name`, `description` and `input_schema`, and the list is passed as `tools`.